**The three headline changes in "Also shipped this week: December 14–18"**

Anthropic published the changelog post "Also shipped this week: December 14–18" on Dec 19, 2026. It groups its updates under two headings, one for developers and one for admins, and opens by naming three of them: selecting text and opening links by keyboard in Claude Code's fullscreen mode, bringing back older messages in VS Code, and company sign-in for Claude Code through an organization's LLM gateway.

The first change consists of two shortcuts. When Claude Code is in fullscreen mode and the prompt is empty, Shift+Left produces a cursor from which the developer can select text. Ctrl+] then opens the link that lies under that cursor.

The second change belongs to Claude Code for VS Code, which gained a control named Show older messages. It restores earlier messages in two situations: when a developer reopens a compacted session, and when a developer is working in a very long session.

The third change is addressed to admins, and it applies to organizations that run Claude Code through their own LLM gateway. Those admins can now configure company sign-in through device management. People in the organization then sign in through its identity provider, and no `apiKeyHelper` script is involved.

Of the three headline items, the fullscreen shortcuts and Show older messages are used directly by the developer, while company sign-in has to be set up by an admin.